**Q: Where do I control whether people in our Claude org can push their own plugins out to everyone? And is there a second switch for skills?**

One setting handles both. In a Claude Team or Enterprise organization, open **Organization settings**, go to **Policy**, and find **Publishing**. It decides two things: whether members can publish what they made to your organization's library at all, and whether each publish request waits for a reviewer before other members get it. Skills and plugins follow the same value, so you won't find a separate control for each. The choices are **Requires review**, **Open**, and **Off**. Depending on your layout, **Policy** is either a tab on the **Plugins & skills** page or its own page under **Library**.